# Pull request: replace `BetaAutoResumeMiddleware` with an explicit resume

This change concerns Resumable Messages (beta) in our Python client. Until now the SDK resumed paused turns for us. After this change our code enables the feature and returns the token, so that we can inspect a paused response first.

```python
import anthropic

client = anthropic.Anthropic()
messages = [{"role": "user", "content": "Write a 20,000-word guide to SQL indexes."}]

def send(resumption_field):
    with client.beta.messages.stream(
        model="claude-opus-5-6",
        max_tokens=32768,
        messages=messages,
        resumption=resumption_field,
        betas=["resumption-2026-10-08"],
    ) as stream:
        return stream.get_final_message()

paused = send({"type": "enabled"})

resumption = None
if details := paused.stop_details:
    match details.type:
        case "max_tokens" | "server_timeout" | "pause_turn":
            resumption = details.resumption

if resumption and resumption.type == "available":
    if paused.content:
        messages.append({"role": "assistant", "content": paused.content})
    resumed = send({"type": "enabled", "token": resumption.token})
```

**Notes for reviewers**

- The middleware used to send the beta header and enable the feature. We now supply both halves ourselves, `betas` and `resumption`. The first call has no token, and the resuming call adds one.
- `send` fixes `model`, `max_tokens` and `betas` in one place. A resuming request repeats the original and may differ only in the fields that are allowed to change. Here the differences are the assistant blocks in `messages` and the token.
- The `match` reads `details.resumption` for three stop types only, and the last `if` resumes only when its type is `available`.

**Known limit.** This resumes once. Without the middleware, we must keep returning tokens until the turn ends, so a follow-up adds the loop.

**Unchanged.** Our checks on credentials, cloud platform rules and client timeout applied under automatic resuming and still apply.